**Q: My admin sent me our company's Claude invite link, but I get an error after logging in. I used my personal email address. Is that the problem?**

It likely is. An invite link for a Claude Team or Enterprise organization works only for users whose email address is on the organization's allowed domains list. After you authenticate, your email domain is checked against that list, and anyone whose domain doesn't match sees an error, even with a valid link.

To join, you need an email address on one of the allowed domains. If you believe your address should already qualify and the error is a mistake, contact your admin.